**Patterns and templates in the Pitch Agent's pitch-deck skill**

A pitch deck template is a set of pre-designed slides with placeholders for titles, tables, charts, metric callouts and footnotes. The Content Mapping Reference, a file in the pitch-deck skill of the Pitch Agent plugin in Anthropic's financial-services repository, describes what common slides tend to contain. A transaction comparables slide, for instance, typically has a deal table, valuation multiples such as EV/EBITDA, and summary statistics, while a financial summary slide separates historical (A) from projected (E) figures.

These descriptions are not a specification. The reference states that its guidance covers common patterns rather than requirements, and it closes with this sentence: "The goal is to populate the template as designed, not to redesign it."

Four rules turn that goal into practice for a specific template:

| Rule | What it means |
|---|---|
| Follow the template | If the template uses different section names, use those names. |
| Match template style | Use the fonts, colors and bullet styles the template already has. |
| Preserve template structure | Do not rearrange sections unless necessary. |
| Respect template spacing | Content should fit its designated area without overflow. |

The reference asks for an analysis of the template before any content goes in. That analysis records the color scheme, the fonts and sizes already set, the box styling, the bullet symbols and the alignment patterns, which covers the fonts, colors and bullets named in the style rule. It also separates instruction boxes, which should be reformatted or removed in the final output, from output areas, where the content belongs.